Petra's warehouse software has an unusual layout, described in an architecture document in the repository. She wants a vulnerability scan to know those facts before it judges the code.

The Claude Security plugin in Claude Code accepts facts about a system in two forms: up to 10 named files in the folder being scanned, or notes that she types herself. She can give them when the scan asks, or in her request:

```text
/claude-security scan this repository, and read docs/arch.md first
```

Petra rereads the file beforehand. Only notes and files that are up to date and trusted should be given, because a wrong statement can hide a vulnerability. If she wants patches from this scan, she commits the files that she names instead of stashing them.